**`/goal clear` in Claude Code**

`/goal clear` removes the active goal from a Claude Code session before the goal resolves. A goal is a completion condition, set with `/goal <condition>`, that keeps Claude starting new turns until it's met.

```text
/goal clear
```

When a goal was active, Claude confirms the removal by printing `Goal cleared:` followed by the condition text. When nothing was active, the reply is `No goal set`.